A university lab releases its data-processing code publicly, and the graduate student who maintains it wants to know where to turn for help from Anthropic and how Anthropic handles flaws it discovers. Anthropic's cybersecurity solutions page points to three things under its support for open-source security. Claude for Open Source takes applications, so that is where a maintainer applies. The CVD policy, short for coordinated vulnerability disclosure, is the document to read on disclosure; Anthropic says it discloses vulnerabilities responsibly when Claude finds them. The third item is Anthropic's work with the Linux Foundation. The student's first question leads to an application through Claude for Open Source, and the second leads to the CVD policy.